**Pairing session transcript: giving a build pipeline its own identity on Claude Platform**

**Priya:** Our pipeline runs on my personal key. What should it run as?

**Tomás:** A service account. That is Claude Platform's non-human identity, with an ID starting `svac_`. Either a service account key or a Workload Identity Federation token can act as it.

**Priya:** I'd like federation, since our build system already issues OIDC tokens. Can I set it up through the Admin API?

**Tomás:** That depends on your account. Claude Console and Claude Enterprise organizations can use the Admin API, claude.ai Team plan organizations can't, and an individual Console account can't create an Admin API key until it sets up an organization at `platform.claude.com/settings/organization`. The federation endpoints don't apply to Enterprise. Our company has a Console organization, so run this Python SDK check:

```python
import anthropic

client = anthropic.Anthropic()
organization = client.organization.retrieve()
print(f"name: {organization.name}")
```

**Priya:** It printed our company name.

**Tomás:** That call hits `/v1/organizations/me`, which reports the organization your credential belongs to. The full response has `id`, `type` (the value `"organization"`) and `name`.

**Priya:** What comes next?

**Tomás:** Register the build system's OIDC identity provider as a federation issuer. It gets an `fdis_` ID, and its tokens may then assert workload identity for our organization. After that, add a federation rule, `fdrl_`, which maps the issuer's tokens to the service account and to scopes.

**Priya:** I ran the check with an Admin API key. Can I keep using it?

**Tomás:** Not for this work. The service account, issuer and rule endpoints take only an access token with the `org:admin` scope, and a user needs the admin role to obtain one.